At an engineering firm, the proxy in front of Microsoft Foundry adds its own `Authorization` header to requests, so developers were never issued a Foundry key. Hana, the administrator, noticed people typing a dummy value into the key variable just to fill it.

Claude Code has a setting for this kind of LLM gateway (a proxy between Claude Code and the model provider). For one that injects its own `Authorization` header, Hana sets `CLAUDE_CODE_SKIP_FOUNDRY_AUTH=1` and leaves both `ANTHROPIC_FOUNDRY_API_KEY` and `ANTHROPIC_FOUNDRY_AUTH_TOKEN` unset:

```bash
export ANTHROPIC_FOUNDRY_BASE_URL=https://llm-gateway.example.com/foundry
export CLAUDE_CODE_SKIP_FOUNDRY_AUTH=1
export CLAUDE_CODE_USE_FOUNDRY=1
```

Requests then leave Claude Code with no Azure credential. An `Authorization` header that a developer supplies, for example through `ANTHROPIC_CUSTOM_HEADERS`, is preserved. In `/status`, the Foundry setup shows an auth skipped row only when this variable is set.